Three developers on one team may authenticate differently: one exports `ANTHROPIC_API_KEY`, another sets `ANTHROPIC_AUTH_TOKEN`, and the third has signed in with `ant auth login`. The same Ruby line serves all of them, because the Anthropic Ruby SDK resolves any of these credentials from the environment when the client gets no arguments. This is the preferred setup for local development, and it avoids a hardcoded key. Reserve `Anthropic::Client.new(api_key: "your-api-key")` for injecting one specific key.

```ruby
require "anthropic"

client = Anthropic::Client.new
```